**Q: I just set up a fresh Debian 12 machine with plenty of RAM, and the Claude Desktop readiness check says `Result: NOT SUPPORTED`. Is my hardware out of luck?**

Not necessarily. On Linux, where Claude Desktop is in beta, the readiness check tests whether the device can run the virtual machine used for tasks, and it prints `Result: NOT SUPPORTED` until the QEMU and UEFI firmware packages are installed. If your fresh machine lacks them, that alone produces the result. Installing Claude Desktop from Anthropic's repository brings those packages in by default:

```bash
apt install claude-desktop
```

Once the packages are present, run the check again without `sudo`, from the folder that holds it:

```bash
chmod +x cowork-readiness-check && ./cowork-readiness-check
```

A ready device then prints `Result: SUPPORTED`.